To log every outgoing call, Emeka monkey-patched the HTTP layer of the Anthropic Ruby SDK in his analytics app, and the patch breaks with upgrades. He also wants Claude to run code on survey data and fetch web pages using newer tool versions.

Version 1.49.0 of the SDK, released on 2026-06-18, added HTTP middleware to the client. Middleware is code that sits in the path of the client's HTTP traffic, so his logging can move there. The same release added support for the `code_execution_20260120` tool.

For fetching pages, version 1.51.0 (2026-06-29) added support for the 20260318 web fetch tool. Emeka gets middleware and code execution from 1.49.0, and he needs 1.51.0 or later to have the 20260318 web fetch tool as well.